**Three prefixes, or just one**

Exactly three routing prefixes, `global`, `us` and `eu`, with no `jp` and no `au`: on Amazon Bedrock that describes Claude Fable 5.2 (`anthropic.claude-fable-5-2`), Claude Mythos 5.2 (`anthropic.claude-mythos-5-2`, limited availability) and Claude Opus 4.5 (`anthropic.claude-opus-4-5-20251101-v1:0`, deprecated). A narrower case accepts `us` and nothing else, not even `global`, so its inference profile ID is `us.anthropic.claude-opus-4-1-20250805-v1:0`. That model is the deprecated Claude Opus 4.1.